A finance manager at a logistics company has already committed spending to Anthropic. Now the operations team wants a tool that another vendor built on top of Claude, and she wonders whether that purchase has to come out of a separate budget line or whether the commitment can cover it.

Claude Marketplace addresses this. Listed on the Claude Platform page at claude.com, it lets customers use their existing Anthropic commitment to pay for Claude-powered solutions from Anthropic's partners. Two conditions matter for her: the company needs an existing commitment with Anthropic, and the solution has to be a Claude-powered one offered by an Anthropic partner. If the operations team's vendor is such a partner, her existing commitment is the means of payment through Claude Marketplace.